`anthropic-version`, `anthropic-beta` and `authorization` are the three headers on a raw HTTP request that sets up customer-owned storage on Google Cloud Storage through the Claude Platform Admin API. Customer-owned storage is part of Enterprise Frontier Safeguards (EFS), currently in beta. With cURL, the values are these:

```
anthropic-version: 2026-10-21
anthropic-beta: efs-2026-10-01
authorization: Bearer $ANTHROPIC_AUTH_TOKEN
```

`$ANTHROPIC_AUTH_TOKEN` contains an access token with the `org:admin` scope, from an account that has the admin role. The token is short-lived, so replace it after a 401 error.